An e-learning company's quiz generator on EC2 obtains identity tokens from AWS STS without trouble, yet the Claude API rejects every sign-in with a `401`. The engineer had typed the token issuer's address into the Claude Console by hand.

In Workload Identity Federation, the most common AWS-side cause of a failed exchange is an `iss` mismatch. The AWS account's STS issuer URL must match the `issuer_url` of the registered federation issuer exactly.

The account's URL appears in the AWS console under **IAM > Account settings**, in the **Get Token Issuer URL** field, once outbound web identity federation is enabled. It is unique to the account. The engineer compares it character by character with the registered issuer:

```json
{
  "name": "aws-sts",
  "issuer_url": "https://<uuid>.tokens.sts.global.api.aws",
  "jwks": { "type": "discovery" }
}
```

The authentication history page in the Claude Console shows the actual deny reason.